**I'm new to this, so forgive me if it's obvious. I read that Claude Managed Agents can split work among several agents. I'm assuming the helpers are all copies of the main agent with the same setup. Is that how it works?**

No, each helper has its own setup. The feature is called multiagent orchestration, and Anthropic announced its public beta for Claude Managed Agents on May 6, 2026. One agent, the lead agent, breaks the job into pieces and hands each piece to a specialist agent. Every specialist has its own model, its own prompt, and its own tools. The feature is available under the standard `managed-agents-2026-04-01` beta header.